To call the Claude API from a shell script, or to work with it interactively at a terminal, Anthropic supplies a command-line tool with typed flags and response transforms. The command is named `ant`. Its repository carries a different name, `github.com/anthropics/anthropic-cli`, and that is where releases are published. Version `2.24.0` is the newest release of the `ant` CLI.